Reviewing request logs from a Claude Platform integration, an engineer finds two `POST` calls to the Skills API. One went to `/v1/skills` and carried no ID in its path. The other went to `/v1/skills/skill_abc123/versions`, naming a skill that already existed. The first call was Create Skill. The second matched the pattern `/v1/skills/{id}/versions`, which makes it Create Version. These are the two `POST` operations that the Skills API has.